A dashboard on the office wall is Marek's side project. He is a backend developer at a design agency and wants a day-by-day picture of his organization's Claude activity, fed by a small Go service rather than numbers that a colleague types in.

The call for this in the Anthropic Go SDK is `client.Organization.Analytics.Summaries.List`. It takes a context and an `anthropic.OrganizationAnalyticsSummaryListParams` value, and it sends GET `/v1/organizations/analytics/summaries`. What comes back is a `*pagination.PageCursor[anthropic.AnalyticsSingleDayActivitySummary]`, a page whose items are single-day activity summaries, along with an `error`. Marek should mind the spelling: the resource is plural (`Summaries`), while the params type uses the singular `Summary`.

```go
// query is an anthropic.OrganizationAnalyticsSummaryListParams
page, err := client.Organization.Analytics.Summaries.List(ctx, query)
if err != nil {
	return err
}
```